**`diagnosis_state` in the claude-for-manufacturing downtime record**

`diagnosis_state` is a required enum in the downtime record of the claude-for-manufacturing plugin, with the values `advisory`, `technician_confirmed` and `superseded`. Its job is to keep advice labelled as advice. Chain 4, which runs from a breakdown to the next report, pauses at a human working a physical machine, and the diagnosis is advisory throughout. According to the contract, a report that presents an unconfirmed leading cause as the reason for a stoppage is asserting something no one verified.

```yaml
diagnosis_state: advisory
```